A data engineer named Tomasz wrote a file to make Claude Code answer like an analyst, but the `/config` picker lists it by its file name with no description. No error message appeared.

His file is a custom output style, a Markdown file whose YAML frontmatter (the block between `---` markers) holds its settings. Two kinds of mistake can hide there. When a field is misspelled, such as `descripton`, Claude Code ignores it and reports no error. When the YAML fails to parse, the style still loads, but under its file name and with no fields set.

To see a parse error, Tomasz runs:

```bash
claude --debug
```

For typos, he compares his spelling with the valid fields: `name`, `description`, `keep-coding-instructions`, and `force-for-plugin`. After editing during a running terminal session, he restarts Claude Code to pick up the change.